**Before I list the bugs, does the reader need anything else?** *My draft on why our Claude Fable 5.1 agent loses its thinking blocks jumps straight to the guilty functions.*

Two sections come ahead of the bugs. Preserved thinking on the Claude API invalidates a thinking block when something sent before it changes, and a migration report on that problem opens with its assumptions: scope, traffic classes, platform and model, enforcement status and quality bar.

The baseline is second, with three measurements. Give the share of conversations that have a break, the first-break turn as both median and range, and the replayed-thinking coverage of the slice, meaning how much of the tested traffic actually sent thinking back. Count conversations rather than requests, since one stale block fails again on every later request that replays it.